**Getting credentials to a plugin's MCP server**

Passing a database URL or API key to a locally run (stdio) Model Context Protocol (MCP) server in a Claude Code plugin is done with the `env` object:

```json
{
  "command": "python",
  "args": ["-m", "my_mcp_server"],
  "env": {
    "DATABASE_URL": "${DB_URL}",
    "API_KEY": "${API_KEY}",
    "LOG_LEVEL": "info"
  }
}
```

A server with `"type": "http"` can carry a static or environment-variable token in `headers`, as in `"Authorization": "Bearer ${API_TOKEN}"`, with the needed variables listed in the README. Both approaches are authentication patterns from mcp-integration, a skill of the plugin-dev plugin.